Hard-coding credentials is a known path to failed authentication on the Claude API. A key pasted into a script can be exposed when that script is seen by others, and a leaked key can end in a 401 response. Revoked or deleted keys are among the causes of that status. Keeping the secret out of the code prevents this kind of leak, and the place for it is an environment variable named `ANTHROPIC_API_KEY`.